Asking an agent to fix a typo in `config.json` leaves the uploaded original exactly as it was. In Claude Managed Agents, a beta feature, the corrected version ends up as a separate file that the agent writes at another location within the sandbox. The cause is that files mounted in a session are read-only copies, open to the agent for reading but not a means of editing the upload they came from.